**Worked Example: From a Recipe Idea to a Carrefour Order**

This example follows a shopper who uses the Carrefour plugin for Claude. It relies on what the plugin's French-language listing says and on the names of the plugin's eight tools, which are the operations it makes available to Claude.

*The request.* A shopper has a recipe in mind and asks Claude about it. A recipe idea is one of three starting points that the listing names. The other two are an upcoming event and a full grocery shop, so a shopper preparing for either would begin the same way.

*The cart.* According to the listing, the plugin turns the idea into a shopping cart: "transformez une idée en panier, en un instant" ("turn an idea into a cart, in an instant"). Three tool names refer to products and the cart:

```
search_products
search_multiple_products
add_to_cart
```

*Store, pickup and delivery.* Four more tool names refer to a store, a pickup mode or a delivery location:

```
search_store
set_store
set_pickup_mode
auto_select_delivery_location
```

The remaining tool, `get_user_info`, brings the total to eight.

*The order.* The last step belongs to the shopper and takes place on Carrefour's own site. The listing says "finalisez en un clic votre commande sur le site Carrefour.fr", meaning that the user finalizes the order in one click on the Carrefour.fr website. None of the eight tool names mentions checkout or payment.